**A teammate says I should send everything to Claude Code in the cloud now. But I usually change my mind after seeing Claude's first few edits. Is the cloud still right for me?**

For that kind of task, no. When you aren't sure of the right approach, or you expect to redirect Claude based on what you see, use a local Claude Code session in Claude Desktop, your terminal, or your IDE. Local sessions give you feedback right away, so you can change course while Claude is still working. A cloud session, which runs on cloud infrastructure against a GitHub repository, is built around assigning a task and reviewing the finished result. That suits well-defined work, but with frequent course correction you don't want to be waiting on a complete result.